**Give me efficiency reasons, not capability claims. What did Claude Opus 4.8 improve over Claude Opus 4.7?**

The May 28, 2026 launch brought two such changes.

First, prompt caching applied to shorter prompts. The minimum cacheable prompt length on Claude Opus 4.8 was 1,024 tokens, lower than the minimum on Claude Opus 4.7.

Second, thinking tokens were spent more selectively. With adaptive thinking enabled, Claude Opus 4.8 triggered reasoning only when a turn needed it. At the same effort level, this wasted fewer thinking tokens than Claude Opus 4.7 did. The second improvement depended on adaptive thinking being enabled.